One span for every request sent: that is the tracing output a Ruby developer can get from the `anthropic` gem when calling Claude. The behavior depends on a step in the application itself, which has to register a tracer provider. The standard involved is OpenTelemetry, and with its tracer provider registered, the Anthropic Ruby SDK emits these per-request spans, which can be forwarded to the team's observability platform.